`memories.retrieve` returns the current head of a memory, meaning its latest state, in a Claude Managed Agents memory store (public beta). A memory is one text file in the store, and this call never gives an older state of it. History is served by the memory version endpoints under `client.beta.memory_stores.memory_versions`, which expose the immutable snapshots made at each mutation. The Python SDK read of the head looks like this:

```python
mem = client.beta.memory_stores.memories.retrieve(memory_id, memory_store_id=store.id)
print(mem.content)  # current head
```